**Q: Why does the manufacturing RFQ intake skill make such a point of chasing replies and flagging quiet inquiries? Couldn't it stop once the recommendation is written?**

The customer-inquiry-intake skill in the Claude for Manufacturing plugin says outright that this step is not optional. Step 7 covers two jobs: folding customer answers back into the inquiry, and surfacing an inquiry as stale when no reply arrives within the set interval. According to the skill, silently aging out is the single most common way an RFQ (request for quote) joins the unbid book, meaning the requests that never get bid. It describes that unbid book as the number the skill exists to reduce, so skipping step 7 would leave that most common route open.